A token that manages a Claude Console organization but can't call Claude is what you get from the fallback for one specific `ant` CLI login failure. The failure happens on a sign-in with `--admin` and reads `This organization doesn't allow signing in without an API key`. When you see it, go through the sign-in commands again, swapping `--admin` for `--scope "org:admin"`. The login line then looks like this:

```bash
ant auth login --profile admin --scope "org:admin"
```